**We have a rollback runbook in a wiki that we've hardly ever used. Is that enough once Claude Code is deploying for us?**

A runbook that a human follows under pressure is the traditional approach, and an AI-native pipeline asks for more. Rollback should be the most rehearsed path you have: one command that the agent can run, exercised regularly in staging.

It needs to be proven before the agent depends on it. In the AI-native SDLC playbook, the closing the loop play (Stage 6: Maintain) calls this same rollback when a control band is breached. Exposing rollback to Claude Code as an MCP tool, scoped per environment, is how the agent gets access to it.